Console output that marks reasoning apart from the final answer needs only two statements per response block in the Claude API Java SDK. One fires for thinking blocks and prints `t.thinking()` after a tag; the other fires for text blocks and prints `t.text()`. Both hang off `ContentBlock` through `.ifPresent(...)`. This Claude Opus 5.6 request opts in to summarized display, because thinking text is omitted by default on that model.

```java
MessageCreateParams params = MessageCreateParams.builder()
    .model("claude-opus-5-6")
    .maxTokens(16000L)
    .thinking(ThinkingConfigAdaptive.builder().display(ThinkingConfigAdaptive.Display.SUMMARIZED).build())
    .addUserMessage("What is 27 * 453?")
    .build();

for (ContentBlock block : client.messages().create(params).content()) {
    block.thinking().ifPresent(t -> System.out.println("[thinking] " + t.thinking()));
    block.text().ifPresent(t -> System.out.println(t.text()));
}
```